Before handing an MCP server to a veterinary clinic, Tomás wants a short checklist for reviewing its tools, the functions that Claude can call to look up appointments and schedule visits. So far each tool has a one-line label written from memory.

Claude picks an MCP tool and its values from the tool's name, description, and inputs alone, so anything unwritten becomes a guess. For each tool, Tomás should write down four things:

1. What it does.
2. When to use it.
3. What it can't do.
4. Which values each input expects.

For an appointment search, that might mean saying that it finds open slots, that it should be called before scheduling a visit, that it doesn't show which vet is on duty, and that the visit length is given in minutes.